**Why the stream is undefined in a Zoom Video SDK web app**

An undefined stream in a browser app built on the Zoom Video SDK for Web points to a problem of call order. No stream object exists for the app until the session is joined, so asking for it too early yields nothing usable. The fix given in the Zoom plugin's video-sdk/web skill is to wait until `join()` has completed and request the stream afterwards. The method subject to this rule is `getMediaStream()`.